**Reconnect in Claude Code's `/mcp` command**

The Reconnect action under `/mcp` changed in two ways in Claude Code 2.1.139 (May 11, 2026). First, it began picking up edits made to `.mcp.json`, so a restart was no longer required for them. Second, when an attempt to reconnect to an MCP (Model Context Protocol) server failed, it displayed the HTTP status and the URL.